# Questions and answers: filtering Claude Enterprise per-user cost

These answers concern `GET /v1/organizations/analytics/user_cost_report`, the legacy endpoint that reports cost per user for Claude Enterprise organizations. It requires an API key with the `read:analytics` scope.

**How many values fit in one filter?**
Each array filter holds up to 100 items.

**Which filters narrow by how the request ran?**
`models[]` and `products[]` both include everything by default. `speeds[]` selects the inference mode, `fast` or `standard`. `context_windows[]` selects a context-window pricing tier, `0-200k` or `200k-1M`. `inference_geos[]` selects the inference region: `global`, `us`, or `not_available` for rows whose region is unset.

**How do I select particular people or groups?**
`user_ids[]` takes tagged user IDs. `rbac_group_ids[]` selects RBAC (role-based access control) groups, given as tagged IDs of the form `rbac_group_...` or as bare group UUIDs. A row matches if the user belonged to any listed group on the UTC day of the usage. Usage without group attribution is never returned by that filter.

**What exists for Claude Tag, meaning Claude in Slack?**
`slack_channel_ids[]` filters by the originating Slack channel. `claude_tag_categories[]` filters by spend category (`dm`, `engaged`, `monitoring`, `proactive`, `scheduled`), and uncategorized usage never matches. `claude_tag_user_ids[]` takes Slack user IDs such as `U0123ABCDEF`, not claude.ai user IDs. It skips usage outside Claude Tag and Claude Tag usage not attributed to a single user.

**Can deleted users be hidden?**
Yes. Set `exclude_deleted_users=true` to omit rows for users with `deleted: true`. The default is false. Pages may then come back shorter than `limit`, the requested page size, so keep paging with `has_more` and `next_page` instead of counting rows.